**I nudge Claude Sonnet 5.5 for status on every silent step, then strip the nudges from history to keep it clean. Good practice?**

Both habits should change. First, cap the reminders: when a turn stays quiet after two or three, send no more. Claude Sonnet 5.5 is trained to resist malicious instructions that arrive through tool results, and harness text that keeps appearing right after those results can look to it like possible prompt injection.

Second, don't strip them. Each reminder you have sent should remain in the conversation history on later Claude API requests, because that keeps the prompt cache and preserved thinking intact. The recommended form is a turn-scoped system message (in beta), a one-turn reminder appended after several consecutive silent tool-calling steps, such as five.